Finding Activity Feed entries dated to a period when the Compliance API was off does not mean that all activity was captured. Most recording pauses while the Compliance API is disabled, and what is missed stays unrecoverable. One event category continues regardless in organizations enrolled in the feature: Access Transparency events. Because of this, the feed can even hold some of them from before the Compliance API was first enabled.